A warehouse operations lead resigned in the spring. Months later, the company's employment counsel remembers that he was one of the people told to keep records for a pending lawsuit, and a reminder letter to him will no longer protect his mailbox.

The legal-hold skill in Anthropic's claude-for-legal litigation-legal plugin covers this in its `--refresh` mode, which reaffirms an existing hold. If a custodian, a person named to preserve material, has left the company since the last refresh, the skill flags it as a preservation action item. The reason is that a departing employee's files and email archive need to be preserved at IT level, not just through a notice to the individual.

The skill records the departure in the matter's `history.md` as a separate entry requiring action. It does not reach into company systems, so IT carries out the preservation.